Weeks ago, Ravi set `CLAUDE_CODE_EXPERIMENTAL_AGENT_TEAMS=1` to try something out. Today he asked Claude Code to look into a flaky build, and several independent sessions appeared that he never requested.

That variable enables agent teams, an experimental feature in which a lead session coordinates teammates, each a separate Claude Code instance. While it is enabled, Claude launches a teammate whenever it calls the Agent tool with a `name`, and Claude Code doesn't ask for confirmation. There are two exceptions: the call is a fork, or it passes `isolation` on the call itself.

Claude also names ordinary subagents, which work within a single session, on its own so that it can message them later. Those calls follow the same rule, which is how Ravi's team formed. To get subagents instead, he turns agent teams off.